The requirements file for a used-bookstore marketplace is open, and its developer is deciding what to install so that sellers can log in with their Claude accounts. She expected a ready-made client library with a login method.

None exists for this job. Sign in with Claude, in beta on Claude Platform, runs on `auth.claude.com`, and no SDK covers that host. The back end calls it directly over HTTP. In Python, the example code needs two packages: `httpx` for the HTTP calls, and `authlib` for a helper that hashes a Proof Key for Code Exchange (PKCE) code verifier into its `S256` code challenge.

```python
# Needs httpx and authlib
import httpx
from authlib.oauth2.rfc7636 import create_s256_code_challenge

AUTH = "https://auth.claude.com"
```

She adds `httpx` and `authlib` to her requirements and writes the requests herself. Endpoints and parameters can change during the beta.